An uptime target of 99.5 percent, backed by prioritized computational resources, belongs to one of the Claude API's three service tiers: Priority Tier. The default standard tier works differently, handling requests alongside all others with best-effort availability. Only organizations that already hold a Priority Tier capacity commitment can use the tier with the 99.5 percent target. Commitments are off sale, and teams that need guaranteed capacity are directed to contact Anthropic sales.